Record, create, switch: those are the Helm steps for giving a Claude Enterprise MCP tunnel install a connect token from the correct tunnel, needed when its own token isn't on that tunnel's page. Note the old Secret's name, then store the Owner-supplied token in a new Secret whose name ends in a timestamp.

```bash
(
  printf 'Connect token: '; read -rs TOKEN; echo
  [ -n "$TOKEN" ] && printf %s "$TOKEN" |
    kubectl -n mcp-tunnel create secret generic "tunnel-connect-$(date +%Y%m%d%H%M)" \
      --from-file=connect-token=/dev/stdin
)
```

Substitute your install name if it isn't `mcp-tunnel`, and on a research preview tunnel be on release 3.0.0 or later. Both the recording and the switch use `tunnel.connectTokenSecret`.